The founder of a small analytics startup has one customer who was a perfect match and wants more companies like it. The Common Room plugin's prospect skill handles "find companies like [X]" as a lookalike search with a fixed lookup order. Claude first looks for the reference company in Common Room. If it isn't there, Claude finds it in Prospector, where companies not yet in Common Room are stored as `ProspectorCompany`. Web search is used only if Prospector returns nothing.

From the reference company, Claude extracts industry, employee range, tech stack, funding stage and geography, and proposes those as filter criteria. The search waits until the founder confirms which ones matter. She might keep industry and tech stack, for instance, and drop geography.